Validated tool inputs and schema-conformant JSON became something a developer could have guaranteed from Claude Opus 4.1 and Claude Sonnet 4.5 on November 14, 2025. Strict tool use handled the first case and JSON outputs handled the second. Both belonged to one feature, structured outputs, which launched in beta that day behind the header `structured-outputs-2025-11-13`. The header requirement was dropped on the Claude API on January 29, 2026 for Claude Haiku 4.5, Claude Opus 4.5, and Claude Sonnet 4.5; Bedrock and Foundry support stayed in beta at that point.